**Is Anthropic's Usage and Cost Analytics API an Enterprise-only thing? The word "Analytics" makes me think so.**

No, the Usage and Cost Analytics API (beta) serves both products, and only the credential changes. A Claude Console (Claude Platform) organization calls it with an Admin API key, which looks like `sk-ant-admin01-...`, or with another Admin API credential. A Claude Enterprise (claude.ai) organization calls it with an Analytics API key. The two legacy options are each limited to one product: the Usage and Cost API works only for Claude Console organizations, and the cost and usage endpoints of the Claude Enterprise Analytics API work only for Claude Enterprise organizations.